# Help-desk handbook: questions from people who connect through Claude

Our connector lets new users create an account with their Claude identity while they add the connector in Claude. Signing in with Claude is a Beta Service, so its behavior can change. These are the tickets to expect and the background for each one.

**"What is my password?"** Someone who signed up with Claude never set a password with us. Point them to the Claude sign-in button, which sits on our login page next to the other options so that these users can get back in on later visits.

**"I can't use my Claude account anymore."** People who lose access to Claude are a case that a connector developer is expected to plan for. Follow our plan for these accounts.

**"I never saw a Continue with Claude choice."** Claude's dialog box doesn't appear for everyone who adds a connector. If the person is logged out and Claude's request arrives without the parameter `idp_hint=claude`, our authorization server shows the login page. The Claude button on that page starts the sign-in request to Claude. Any other login method takes them to the permission screen, where they allow access to their account.

**"I installed someone else's plugin and landed on your site."** A plugin is a bundle of connectors and tools, and one that we didn't publish can bring people to us. For that reason, our optional Continue with Claude page states our product's name. The page has a single button, worded with one of the allowed phrases.

**"The button is cut off."** File this as a bug. These pages might open in a small browser window or in a phone's browser, and they are supposed to be checked at that size.